**Question from someone writing their first handler:** Which answers can my server give to a file check, and does Anthropic keep a copy of a rejected file?

**Answer:** Your AI security server returns one of two verdicts, `allow` or `deny`. When verdicts are enforced, `allow` lets the claude.ai upload continue as usual, and `deny` refuses it: Anthropic doesn't store the file and doesn't pass that upload to Claude. A `deny` applies to that upload, though. The app can read a plain text or code file itself and send its text along with the message, and denying the uploaded copy might not stop that text. File checks are in beta for Claude Enterprise organizations.